Wanting an agent that only looks at code, Jonas listed three read-style tools in his Claude Agent SDK options and assumed everything else was now off limits during his audit skill:

```python
options = ClaudeAgentOptions(allowed_tools=["Read", "Grep", "Glob"])
```

That assumption is wrong. Agent Skills, the `SKILL.md` instruction files that Claude invokes, run with the tools of the session. The list in `allowed_tools` (Python) or `allowedTools` (TypeScript) pre-approves the tools it names, so Claude uses them without stopping to ask. It does not restrict the tools left off the list. Jonas's setting spares him approval pauses for reading and searching, but controlling other tools belongs to the SDK's wider permission flow, which includes permission modes and the `canUseTool` callback. The pre-approval itself is ignored when an organization sets `allowManagedPermissionRulesOnly` in managed settings.